# Code review: surfacing a Deprecated feature in a Tier 1 MCP TypeScript SDK

A maintainer of a Tier 1 Model Context Protocol (MCP) SDK for TypeScript on Node.js submits the change below. The function name, the number of the Specification Enhancement Proposal (SEP) and the date are placeholders.

```typescript
/**
 * @deprecated See SEP-NNNN. Earliest removal: <date>.
 */
export function legacyFeature() {
  process.emitWarning("legacyFeature is deprecated; see SEP-NNNN.");
}
```

**Timing.** The author asked whether the obligation began when the SEP reached Final. It did not. The feature turns Deprecated, and its minimum deprecation window starts running, when the specification revision with the deprecation edits is released as Current. From that release onward, a Tier 1 SDK must mark the API surface deprecated in its next release.

**The JSDoc tag.** Approved. `@deprecated` is TypeScript's native mechanism, and the tag cites both the deprecation SEP and the earliest removal date, as required where the mechanism permits. The counterparts are `@Deprecated` in Java, `[Obsolete]` in .NET, and the `Deprecated:` doc convention in Go.

**The runtime warning.** Approved. Tier 1 SDKs should warn when a deprecated feature is exercised, and `process.emitWarning` is the idiomatic route in Node.js. A Python SDK could use `DeprecationWarning`, and a configurable logger also qualifies. The marking is a "must" and the warning is a "should". A Tier 1 SDK that consistently fails to surface a Deprecated feature is subject to tier relegation.

**The follow-up ticket.** The pull request schedules deletion of `legacyFeature` on the grounds that specification removal forces it. That reasoning is wrong, because removal from the specification does not oblige an SDK to drop the feature. The SDK's own revision-support policy sets that timeline.